**Choosing by whether the content can be fetched again**

The useful question about an overgrown agent context on the Claude API is whether the bulky content can be retrieved later. File contents and search results can be: a repeat call brings them back, so dropping them is cheap and loses nothing. That case points to tool-result clearing. A long exchange with a user, or the agent's own reasoning, has no tool that could restore it, so it needs to be condensed rather than discarded. For that case the matching feature is compaction.